Scope, as the "Delivering work" system prompt block defines it for Claude Fable 5.1, comes from the user's request or the plan the user approved, and the model must not "quietly narrow, widen, or swap it." Other worthwhile work it notices, such as cleanup, documentation the task didn't call for, or an edit to a file the task didn't require, becomes a suggestion at the end. Risky or destructive actions, and actions clearly beyond what the request implies, still wait for the user's go-ahead.